**Shutting down a scheduled agent mid-run**

Picture a scheduled agent on Claude Managed Agents (beta) that is mid-run, has a workflow run open and may have exposed a key. The schedule could start another session, so the deployment gets paused, or archived to end it for good. The key gets rotated by its issuer. The open run survives an interrupt and needs a `user.message` requesting that it stop. Only at `idle` can the session be archived, which keeps the history, or deleted when the history is no longer wanted. Ahead of all these actions comes a `user.interrupt` event, sent alone.